**The `thinking` block and its `signature`**

A `thinking` block is a content block in a Claude Messages API response. Its `thinking` field is a string holding the text of Claude's thinking process for that block. Its `signature` field is a value used to verify that Claude generated the block when the block is passed back to the API. The signature is opaque and should not be interpreted or parsed. Passing thinking blocks back is required when using tools with extended thinking, and they must be sent exactly as received, with `signature` intact.